Code written for Claude Haiku 4.5, Claude Sonnet 4 or Claude Sonnet 4.5 may start the model's reply for it by placing some text in a last assistant turn. After a switch to Claude Sonnet 5.6, that request fails with status 400 and the message `This model does not support assistant message prefill. The conversation must end with a user message.` The rejected technique is called prefill, and removing it means that the last message in the request has the user role.